**Q: I've already written up the risks and the benefits separately, so I'm a bit puzzled. What's left to say in Section 2.3.3 of the FDA template in Anthropic's clinical-trial-protocol skill?**

Section 2.3.3, Assessment of Potential Risks and Benefits, is where the known risks and benefits are assessed together. The FDA clinical protocol template in the anthropics/healthcare repository asks it to address three points. First, give the rationale for why exposing participants to risks is necessary. Second, summarize the ways that the study design minimized those risks. Third, include a justification that weighs the risks of participating in the study against the value of the information to be gained.